A small studio uses the Claude API to draft quest dialogue for a role-playing game. One of the features it relies on needs to keep some data on Anthropic's side in order to work. A writer asks the developer whether those saved drafts end up teaching future models.

Anthropic's commitment on this point is direct: data retained for Claude API features is never used for model training without the customer's express permission. The fact that a feature stores something does not itself grant that permission.

The developer can tell the writer that, unless the studio expressly permits it, the retained material is not used to train models. Two related commitments apply to the same data. Anthropic retains only what the feature technically needs, and it purges retained data on the shortest practical time to live (TTL).